Omar maintains build tooling for a robotics club. He is puzzled that a container with restricted networking can download from PyPI even though no registry appears in its list of permitted domains. Two Booleans in the `limited` network policy explain such cases, and the Anthropic Terraform provider's `anthropic_beta_environments` data source shows both.

`allow_package_managers` permits outbound access to public package registries (PyPI, npm, etc.) beyond those listed in `allowed_hosts`, the list of domains the container can reach. `allow_mcp_servers` permits outbound access to MCP server endpoints configured on the agent, likewise beyond `allowed_hosts`. The host list alone therefore does not describe all outbound access. For a cloud environment with a `limited` policy, Omar reads all three together:

```hcl
output "outbound_rules" {
  value = data.anthropic_beta_environments.all.items[0].config.cloud.networking.limited
}
```